After a successful change to a user profile's encryption key or storage bucket settings for Claude on Google Cloud's Agent Platform, the Claude API responds with the settings object. In the sample 200 response, it is marked `"type": "google_managed_data_controls"`, names the profile in `user_profile_id`, carries a timestamp in `updated_at`, includes a `bucket_label_value` string, and reports the two controls under `cmek` and `storage`. That object is `BetaGoogleManagedDataControls`, returned by the beta Update Google-Managed Data Controls endpoint.